**Q: New to the effort setting. When `low` saves money, is it because the agent makes fewer calls?**

In Anthropic's tau2-bench retail test, the calls stayed flat and the output shrank. Effort is a setting that trades cost against intelligence on a given model. On September 6, 2026, a `hillclimb` search from the Claude API skill lowered Claude Opus 5 from default effort to `low`, with caching on. Output tokens fell 34%, and cost per task went from $0.142 to $0.119 USD, 17% cheaper. Pass rate on 57 held-out tasks didn't drop: 76.0% before, 77.2% on the two runs that kept the change, and 77.8% on a later three-run confirm. The result is specific to that model and workload. Claude Sonnet 5 at `low` scored 77.2% against 79.5% at default in a second search.